**I assumed a "report everything, verification comes later" review prompt for Claude Opus 4.8 only works if I build a real verification stage. Do I have to?**

No. A coverage-oriented prompt, one that asks Claude Opus 4.8 to report all issues and says "a separate verification step will do that" about filtering, is usable even when no second step actually exists.

A real split is still worth considering, because moving confidence filtering out of the finding step often helps. When your code-review harness (the pipeline around the model) already includes a separate stage for verification, deduplication, or ranking, say so plainly in the finding prompt: the model's job at that stage is coverage rather than filtering.